**Q: How many examples should go in a Claude prompt? Load it up from the start?**

Start with one. Begin simply with one-shot prompting, which means a single sample input paired with its ideal output. Add more examples as needed, which turns the prompt into a multi-shot prompt.

Let testing decide what to add. Work iteratively: run your prompt evaluation, read the results, and add examples based on what they show. If a tweet sentiment prompt with only "Great game tonight!" labeled "Positive" turns out to miss sarcasm, add a sarcastic tweet labeled "Negative" and test again. Edge cases that Claude might struggle with are the best candidates for additional examples, and the highest-scoring input/output pairs from an evaluation are a good source of them.